`127.0.0.1` is the only address on which port 8400 listens in a Docker Compose deployment of self-hosted Claude Managed Agents after release 0.14.0. Clients on other machines therefore can't connect to that port directly. If you're upgrading from 0.14.0 or earlier and need to serve remote clients, place a TLS proxy on the Docker host.